Mei sells a weather-data service through a Model Context Protocol (MCP) server. Some customers update their clients quickly and others have not touched theirs in months. Her plan is to run two separate servers, one for each group, and she dreads the upkeep.

One server can cover both groups. MCP proposal SEP-2575, "Make MCP Stateless" (created 2025-06-18, status Final), removes the `initialize` handshake from the new protocol version, yet it says that a server wishing to support both old and new clients MAY do so. Such a server continues to implement the old `initialize` RPC for legacy clients and also exposes the new stateless RPCs, such as `server/discover`, for updated clients.

The wording is MAY, so this dual support is Mei's choice and not an obligation. The SEP shows the design as accepted, and she confirms the details in the current MCP specification and its changelog.